Behind a pre-authenticated proxy, meaning a gateway that handles authentication upstream, a TypeScript client for Claude Models on Google Cloud (Anthropic managed) has no need to send a Google bearer token itself. Pointing `AnthropicGoogleCloud` at the proxy with an explicit `baseURL` also removes the need for a `workspaceId`. The token is turned off with `skipAuth: true`, a constructor option that has no matching environment variable.

```ts
import { AnthropicGoogleCloud } from '@anthropic-ai/google-cloud-sdk';

const client = new AnthropicGoogleCloud({
  baseURL: 'https://my-proxy.example.com',
  skipAuth: true,
});
```